**One cause behind two connector sign-up problems**

No sign-up dialog box in Claude and no testable connector in the Claude Console can both come from a single design choice. Ask whether a person must enter something in Claude first, for example typing a server URL or choosing a region, before the connection starts. Any required field of that kind counts. In the beta of signing in with Claude, a connector that displays such a form doesn't get **Continue with Claude**.